**Letting another host handle connector sign-in**

An organization that wants its identity provider's authorization server to issue tokens for a remote MCP server can do so in the Claude Office add-ins on a third-party platform, even though the two sit on different origins. Three conditions apply. The MCP server's protected-resource metadata names that authorization server. The authorization server satisfies each OAuth sign-in requirement, with no exemption from open registration through RFC 7591. Finally, it publishes RFC 8414 or OpenID Connect Discovery metadata whose `issuer` matches what the MCP server lists in `authorization_servers`.